**Q: If I ask Claude to raise the limit on my Pliant card, doesn't that skip my company's usual sign-off?**

It doesn't. Pliant's listing in the Claude marketplace states that card requests and limit changes follow your organization's approval rules, so going through Claude leaves those rules in force. Pliant is a corporate card and spend management platform, and the Cards area of its Claude connector lets you request cards, change limits, lock or unlock cards, and approve requests. The listing also says that changes require your own approval and that the connector works within your existing Pliant permissions.